**Gaps between events while Claude writes a long tool argument**

*Our tool takes one big string argument. When we stream from the Claude Messages API, events stall while Claude composes it. Is there a request-wide switch for this?*

The switch is per tool, not per request. By default the API buffers each key and value of a tool call's `input` until it is complete, and only then emits it as chunked partial JSON, so a delay can appear while the model generates a value. Tool use also supports fine-grained streaming for parameter values. You enable it with `eager_input_streaming` on each individual tool that needs it. If only one of your tools takes a long argument, that tool is where you would set it.